**I have a `design_project_viewed` event with `surface` set to "project_data". That means the person directly read the whole Claude Design project, right?**

Possibly, but the value alone can't confirm it. In the Compliance API activity feed (`GET /v1/compliance/activities`), "project_data" covers two cases. One is a direct data read, which also includes the project's conversations when the reader's access extends to them. The other is a render-token request, which exposes the project's files for the token's lifetime. Both share the value and are not distinguished, so the safe reading is that the full contents were read or made readable. The `design_project_viewed` type is retired, so such events concern only reads from the time it was active.